**Q: Porting a Claude Managed Agents setup from Python to other SDKs. Are the agent field names the same everywhere?**

Several of them change with the language. In Claude Managed Agents (beta), the C# and Go SDKs capitalize the agent fields: `Name`, `Model`, `System`, `Tools`, `Skills`, `Multiagent`, `Description` and `Metadata`. Ruby has one special case, spelling the system prompt field `system_` with a trailing underscore instead of `system`. The field that lists MCP servers varies the most:

| Language | Name for `mcp_servers` |
| --- | --- |
| Java, PHP | `mcpServers` |
| C# | `McpServers` |
| Go | `MCPServers` |

C# and Go are easy to mix up on that last field: Go writes all three letters of MCP in capitals, while C# capitalizes only the M.